Sending a Slack message, an email or an event is what the tools `send_slack_message`, `send_email` and `send_event` are named for. Two further tools, `create_dynatrace_notebook` and `reset_grail_budget`, are named for creating a Dynatrace notebook and resetting the Grail budget. These five accompany the query tools of the Dynatrace MCP Server, a plugin whose Claude marketplace listing marks the package as deprecated and says it is not maintained anymore.